A public health epidemiologist glanced at her list of Claude for Government logins and saw one that began at 3 a.m., when she was asleep. Her first thought was to watch it for a few days and see whether it went away.

She should act immediately. On the **Sessions** tab in the Claude for Government web portal, a session that the user does not recognize should be signed out right away. To be certain everything is cleared, she can select **Sign out *N* other sessions**, which ends every sign-in except the one she is using. If the unrecognized session reappears afterward, or anything else about the list looks wrong, she should report it to her organization's administrator, who can investigate through the agency's identity system.